**Q: Which part of a portfolio company is usually quickest to try AI in, according to the `ai-readiness` skill?**

Back-office work is what the `ai-readiness` skill in Anthropic's anthropics/financial-services repository calls usually the fastest to pilot. The skill has Claude identify the top 2-3 AI leverage points per portfolio company, and it lists three back-office patterns to look for:

- Invoice processing, AP/AR (accounts payable and receivable) matching, and expense categorization.
- Contract abstraction, covering vendor agreements, leases and customer MSAs (master service agreements).
- Month-end close work, including reconciliations, flux commentary and first drafts of lender reporting.